No brief gets drafted for a matter that has not been through intake. To enforce this, Claude is instructed to check the matter log at `~/.claude/plugins/config/claude-for-legal/litigation-legal/matters/_log.yaml` for the slug identifying the matter before writing anything. A matter absent from the log means a refusal and a direction to run `/litigation-legal:matter-intake` first. This check is the conflicts gate, described as unbypassable, in the brief-section-drafter skill of Anthropic's claude-for-legal repository.